Claude in Microsoft Foundry is the offering through which Anthropic's Claude models can be used in Microsoft Foundry. In an announcement titled "Claude in Microsoft Foundry is now generally available", Anthropic said that Claude models had become generally available in Foundry, hosted on Azure. Anthropic directed teams that wanted to get started to open Claude in Microsoft Foundry or to explore the documentation.